**I just got started with a Claude Code project and instead of setup suggestions I see "Couldn't show the setup proposal". Did I configure something wrong?**

The message points to your app version, not your configuration. In Claude Code Projects (public beta), "Couldn't show the setup proposal" appears when the app you have open is older than the **Setup recommendations** that Claude sent. You can refresh the page, or restart the desktop app if that's where you're working. Another option is to ask Claude to propose the setup again.